A scrum master wants one terminal command that takes last sprint's pace of work and her team's AI assistant usage figures and turns both into a report. She is unsure how to get structured numbers into a shell command without breaking the quoting.

The report generation command in the GitHub repository anthropics/claude-code-monitoring-guide does this with `claude -p`. Its prompt tells Claude to use the Linear MCP (Claude Code's connection to Linear, which must be configured first) to analyze the team's velocity for the last sprint and combine it with Claude Code metrics embedded as JSON. The whole prompt is one double-quoted shell string, so every double quote in the JSON is escaped as `\"`. The command opens like this, with sample values:

```bash
claude -p "Using the Linear MCP, analyze our team's velocity for the last sprint and combine with these Claude Code metrics:

{
  \"claude_code_sessions\": 42,
  \"total_cost\": 103.45,
  \"pull_requests\": 23,
```

More metrics follow, then the list of report parts and the closing quote.